**For List Memories on Amazon Bedrock, I figured I'd send `page=1`, `page=2` and so on. Is that how paging works?**

It isn't a page number. In the Claude API beta on Amazon Bedrock, the `page` query parameter of List Memories is a string taken from the previous response. Omit `page` on your first request. That response carries a `next_page` field, and you pass its value as `page` to fetch the following page:

```
GET /anthropic/v1/memory_stores/{memory_store_id}/memories?page=page_MjAyNS0wNS0xNFQwMDowMDowMFo=
```

Repeat with each new `next_page` value. Once `next_page` comes back as `null`, there are no more results and you can stop.